A 400 error awaited any migration that carried custom sampling values over to Anthropic's May 28, 2026 model. If a shared request builder set `top_p`, `top_k`, or `temperature` to something other than the default, the call failed. The fix was to leave all three at their defaults. Teams arriving from Claude Opus 4.7 already knew this rule, since that model enforced it too, and it applied unchanged to Claude Opus 4.8 (`claude-opus-4-8`).